With a decoded token open in one window, the maintainer of a climbing gym's route-description generator sees `"ver": "2.0"`. In the other window, the Claude Console's setup wizard has v1 preselected. The generator runs on Azure Kubernetes Service (AKS) and signs in with Microsoft Entra tokens.

The preselected value doesn't fit this workload. In the **Microsoft Entra** tile of the **Connect workload** wizard, the **Token issuer** selector starts at v1 to serve tenants whose existing app registrations emit v1.0 tokens. A workload receiving v2.0 tokens through Entra Workload Identity needs **v2.0 (login.microsoftonline.com)**.

The federation issuer, Anthropic's record of the tenant that signs the tokens, then looks like this:

```json
{
  "name": "azure-prod-tenant",
  "issuer_url": "https://login.microsoftonline.com/<TENANT_ID>/v2.0",
  "jwks": { "type": "discovery" },
  "max_jwt_lifetime_seconds": 7500
}
```

The `issuer_url` must equal the token's `iss` claim exactly.